**Track projects and chase approvals (Claude Tag use case)**

"Track projects and chase approvals" is a Claude Tag use case for PMs, leads and anyone running a project channel in Slack. Claude Tag is Claude in Slack, reached with an `@Claude` mention. Here Claude posts standing status digests and follows up on sign-offs that have stalled. The use case requires no connection, meaning a tool that an admin links for the channel. An issue tracker is optional.